**Q: I'm new to Claude. If I ask about something happening soon, like a meteor shower, will it actually look that up?**

Yes, provided web search is enabled in your chat and you're using a model that supports it, such as Sonnet 5.5 or Opus 5.5. Web search lets Claude in the Claude apps ground its answers in content from the live web. Questions about recent information prompt a search for current data. "Are there any upcoming meteor showers?" is one example, and "What are the latest developments in quantum computing?" is another. To enable it, click the "+" button in the lower left corner of the chat window and select "Web search." The new Claude experience has no toggle, and Claude searches when it helps.